# What the allowlist's guardrails stop, and what they let through

Replacing an organization's IP allowlist with `POST /v1/organizations/ip_allowlist`, a beta endpoint of the Claude Admin API (header `anthropic-beta: admin-ip-allowlist-2026-10-22`), triggers several checks. Each refusal carries a code in `error.details.error_code`, with related fields next to it in `error.details`.

Three checks operate only while the allowlist is on. A caller whose address isn't listed receives 403 `ip_not_in_allowed_range`. A new list that omits the caller's address is refused with 400 `ip_allowlist_would_lock_out`, and the remedy is a range covering the returned `current_ip`. An empty list is refused with 400 `ip_allowlist_cannot_remove_last_range`: keep a range, or turn the allowlist off in settings first.

Other checks concern size. The list can't grow past 1,000 ranges (`ip_allowlist_too_many_ranges`), one request can't add and remove more than 450 ranges combined (`ip_allowlist_too_many_changes`), and an added range can't be broader than `/8` for IPv4 or `/32` for IPv6 (`ip_allowlist_range_too_broad`, naming the range to split in `ip_range`). All three return 400. A range or list already beyond these limits may remain.

These checks leave a write credential with considerable power. Despite the `/8` ceiling, it can widen the list until every IPv4 address is admitted. The lockout check protects only the caller, so the credential can block every other covered system, including production API traffic in a Claude Console organization. An Enterprise Admin API key with `write:ip_allowlist` also keeps working after its creator changes role or leaves.

Recovery therefore needs its own route. While the allowlist is on, `enforcement.admin_access.type` states where admins or owners can open the settings page: `listed_addresses_only` requires a listed address, and `any_address` permits any, provided that the page is available to the organization. Test the latter from outside the list before relying on it. A write credential used from a still-listed address is the second route, and Anthropic support is the last.